**Tracer provider in Anthropic SDK tracing**

A tracer provider is the OpenTelemetry object that creates spans and passes them to your exporter, the component that ships spans out of your application. When you trace Claude API requests with the Anthropic SDK, the SDK picks up the tracer provider that your application registers. Because of that arrangement, the SDK calls themselves stay the same: a request written before you added tracing needs no edits in order to produce spans.